**The "Inventory" tab**

The "Inventory" tab is part of Organization settings > Plugins & skills in Claude organizations on Team and Enterprise plans. It lists every approved skill and plugin, and it also includes skills and plugins that users created or shared. The tab has a Source filter; setting it to "Your organization" narrows the list so that only the organization's items are shown.